**Q: I figured "content strategy" in a `/competitive-brief` profile just means the rival's blog, and "weaknesses" just means holes in its messaging. Am I missing anything?**

Both parts are broader than that. In the competitive-brief skill of Anthropic's Marketing plugin (knowledge-work-plugins repository), content strategy does cover blog frequency and topics. It also covers the content types produced (ebooks, webinars, case studies, tools), social media presence and engagement approach, thought leadership themes, and the SEO terms the competitor appears to target. Weaknesses include gaps in messaging or positioning, as you expected, along with areas where the competitor is vulnerable and the customer complaint or criticism themes drawn from reviews.